A general counsel at a property developer plans to engage a small engineering firm and a framing subcontractor, and she asks whether any special rules might take these deals outside the usual contractor standard. The worker-classification skill in Anthropic's employment-legal plugin builds that question into its research step. Along with finding the operative classification test for each jurisdiction and purpose, Claude is told to identify any carve-outs or exceptions that may apply, meaning provisions that set certain relationships apart from the general test.

The skill's examples are B2B (business-to-business contracting relationship), professional services, construction and referral-agency exceptions. These are illustrations of what to look for. The skill says it does not state the law, so whether a given carve-out exists in the developer's jurisdiction, and on what terms, must come from current research.